**Worked example: how retention reshapes one local session**

The Compliance API gives Claude Enterprise organizations read access to local sessions, meaning conversations on users' machines (coverage of some products is in beta). Such a session is captured as a series of Claude API calls, and each call expires on its own schedule. No `status` field exists to mark a session as finished or expired, because the server tracks no lifecycle status for it.

*Setup.* A user works in one Claude Code session on June 28, July 1, July 10, and July 20, 2026. Capture started for the organization on June 30. Assume each later call is captured on the day it is made.

*First listing.* The session was already running when capture began, so `created_at` is July 1, its first captured call. `updated_at` is July 20. A session that had ended on June 29 would not be listed, having no captured call.

*Case A: default retention.* Content is stored for 6 years from capture, so both timestamps hold through August 2026. A finite custom conversation retention period for chats or for all data, set on the Data and privacy page under **Organization settings** in claude.ai, would replace the 6 years in either direction. A period for projects or artifacts would not.

*Case B: HIPAA readiness enabled.* The 6-year default is out, and content is stored for 30 days from capture. A shorter custom period would take precedence; assume none is set.

| Query date | `created_at` | `updated_at` |
| --- | --- | --- |
| July 25 | July 1 | July 20 |
| August 3 | July 10 | July 20 |
| August 14 | July 20 | July 20 |
| August 25 | Session not returned | Session not returned |

In either case, being listed does not guarantee complete content: individual messages can be marked unavailable, for instance when Anthropic's data-handling policies withhold them.